**Organization settings > Connectors: registering a tunneled server**

**Organization settings > Connectors** is where an Owner adds an MCP server from a Claude Enterprise MCP tunnel to claude.ai. The engineer supplies the connector URL, the authentication settings to choose, and any OAuth client ID. The Owner clicks **Add** or **Add connector**, selects the custom connector option, and picks **Web** if asked for a type. After entering the URL, name and authentication settings, the Owner leaves **Tunnel OAuth configuration** off and clicks **Add**. An OAuth authorization server that is inside your network or blocks Anthropic can require a different procedure.